**Q: Okay, so the user approved my app and Zoom sent them back with some kind of code. Now what? How does that become something I can call the API with?**

That value is the OAuth 2.0 auth code, and you exchange it for an access token. The authentication reference of the Zoom plugin, in Anthropic's knowledge-work-plugins repository, does this with a POST to `https://zoom.us/oauth/token`:

```bash
curl -X POST "https://zoom.us/oauth/token" \
  -H "Authorization: Basic {base64(clientId:clientSecret)}" \
  -d "grant_type=authorization_code&code={authCode}&redirect_uri={redirectUri}"
```

The `Authorization` header uses the Basic scheme, with the client ID and client secret joined by a colon and base64-encoded. In the body, `grant_type` is `authorization_code`, `code` carries the auth code you received, and `redirect_uri` carries the redirect URI. The resulting access token is what your app uses to call Zoom APIs.